An IT manager at an architecture studio held off on letting staff chat in Claude Desktop and analyze files in depth because both features were labeled Beta. He heard the label was gone, updated the fleet, and found that nothing had switched on.

That outcome matches the release. In Claude Desktop v1.21459.0 (2026-07-14), the managed keys `chatTabEnabled` and `chatAdvancedFileAnalysisEnabled` left Beta, making the Chat tab and advanced file analysis generally available. Availability and defaults did not change, and both remained opt-in.

He still has to enable each one. Through device management he sets both MDM keys to `true`. In a local file or bootstrap remote configuration, they live under `chatSurface`:

```json
{
  "chatSurface": {
    "enabled": true,
    "advancedFileAnalysis": true
  }
}
```